**When a Claude job cannot meet a hardening protection**

Some GitHub Actions jobs in the anthropics/claude-code repository may be unable to run on the `ubuntu-24.04-firewall` runner or to pass `--permission-mode auto`. Skipping the hardening check, or making it weaker, is ruled out by the repository's `CLAUDE.md`. The prescribed route is a recorded exemption: the job and its reason go into the table that matches the protection. A job excused from auto permission mode is listed in `EXEMPT_FROM_AUTO_MODE` and may not set any permission mode. Both kinds of exemption are entered in `.github/scripts/check_workflow_hardening.py`.